Defensive cybersecurity work is the stated purpose of a research preview that Anthropic made available under Project Glasswing. The April 7, 2026 announcement described it as gated, with entry by invitation only, so it was not opened to every Claude Platform user. The offering that Project Glasswing includes for this defensive work is called Claude Mythos Preview.